**How to Begin with Claude Cowork, According to Anthropic's Product Guide**

Claude Cowork is an Anthropic product to which a user assigns tasks, and which can read that user's folders and connect to their apps. Anthropic's product guide gives newcomers a small first assignment: choose one real task this week, hand it to Claude Cowork, and see what comes back. The steps below build on that advice.

1. **Give Claude Cowork access to the material.** The benefit that the guide describes depends on Claude Cowork reading your folders and being connected to your apps. With that in place, Anthropic says, the collecting of context is done before you sit down, and the work that needs you receives attention that has not yet been used up searching. The setup guide *Get started with Claude Cowork* covers switching into Claude Cowork and assigning tasks, and *Use Claude Cowork safely* covers file access best practices.

2. **Pick a single real task.** The recommendation is one task, drawn from your actual work. The guide's list of recurring jobs is a source of candidates: Friday updates, Monday catch-ups, meeting prep and inbox triage. It describes these as work that never justified its own tool and says that with Claude Cowork they happen in the background.

3. **Hand the task over and look at the result.** The guide's instruction at this stage is to see what comes back.

4. **Continue with the guide's habits.** Anthropic says that the habits taught in the product guide compound from that first task onward.